Claude Opus 4.7 and Claude Sonnet 4.6 were integrated across the platform of Rogo, an AI company focused on finance, according to its Head of Product, Strib Walker. Speaking in a customer Q&A with Anthropic, he said the two models powered parts of the core research, analysis, and artifact-generation experience that Rogo's customers relied on every day.